After fixing a typo on a button in her in-chat booking form, a hotel's web developer closes the Claude Desktop window, opens it again and still sees the typo. The file on disk is correct.

The likely cause is caching. According to the build-mcp-app skill in Anthropic's mcp-server-dev plugin, Claude Desktop caches UI resources aggressively. UI resources are the interactive components, or widgets, that an MCP app serves for display inline in chat.

Closing the window is not enough. After editing widget HTML, the skill says to fully quit the app, with ⌘Q or Alt+F4, and then relaunch it. That forces a cold resource re-fetch, so her corrected HTML gets loaded.